**One shared config, one failing agent**

A wind-farm operator gives all its maintenance agents the same settings for pruning old tool output and old reasoning. The turbine-log agent recently switched to sending only new messages, and it alone now gets 400 errors.

That agent uses message threads on the Claude API (beta, header `message-threads-2026-08-12`), and the pruning is context editing. A request with `thread` accepts just one context edit:

| Edit | Result with `thread` |
| --- | --- |
| `clear_thinking_20251015` with `keep: "all"` | Accepted |
| `clear_thinking_20251015` with another `keep` value | 400 error |
| `clear_thinking_20251015` without `keep` | 400 error |
| `clear_tool_uses_20250919` | 400 error |

The value `context_management` in `error.details.unsupported` marks context management or compaction that threads don't support. Give the log agent its own settings without the rejected edits. If it must clear tool output, send the full conversation without `thread`.